A consultant new to the Anthropic Terraform provider wants an agent that neither spawns session threads nor consults an advisor model. He expects to type `false` somewhere and finds no true-or-false switch for either ability.

In the `anthropic_beta_agent` resource, the `advisor` and `subagents` settings under `multiagent.multiagent_20261001` are each set through an optional nested block, either `enabled` or `disabled`. `advisor` decides whether the session's primary thread can consult an advisor model, and `subagents` decides whether the agent can spawn session threads. He turns both off like this:

```terraform
multiagent = {
  multiagent_20261001 = {
    advisor   = { disabled = {} }
    subagents = { disabled = {} }
  }
}
```

The `enabled` blocks can carry options. `advisor.enabled` accepts a `model`, and `subagents.enabled` accepts `inline_agents` and `predefined_agents`. Because `subagents` defaults to enabled, its `disabled` block is the one that changes a default here.